# Design note: `Button` or `Client` for an interactive Claude Code pane

A Claude Code mod needs a pane that reacts to the user. Two elements could serve, and they differ in reach, in how they talk to the mod, and in how they fail.

**Option 1: `Button`.** This control is available on every surface and calls your `onPress` function directly. It has two looks in the terminal:

```javascript
Button({ key: 'more', label: 'Add one', onPress: addOne })
Button({ key: 'tab-one', label: 'One', hotkey: '1', plain: true, onPress: showTabOne })
```

```text
[ Add one ]
1: One
```

The second form sets `plain: true`, which trades the brackets for a visible hotkey.

**Option 2: `Client`.** This element suits animation and pointer input, and it runs only in the terminal and the Desktop app. A second file of the mod draws the region. Because that file gets no mods API, it communicates by posting data, which arrives at the mod's hooks as a `ui.message` event.

**Failure signals.** Either option sits in the element tree that the `ui.render` hook returns. If that tree carries a prop an element doesn't accept, or a child in a place that allows none, the hook fails and the drawing doesn't appear. A line identifies the mod and the broken rule, for example `my-mod: ui.render hook skipped: returned the wrong shape (a tree Pane refuses: Text prop "bogusProp" is not allowed)`. `Client` adds a second path: when its file fails to load, draw, or run, the hooks get a `ui.fault` event (Claude Code v2.1.289 or later).

**Decision.** Tabs and counters use `Button`, since they need only presses and should work in VS Code too. `Client` is reserved for regions that animate or track the pointer.